**Can I run Claude Managed Agents through AWS instead of the Claude API? Who would bill me?**

Yes. Claude Managed Agents is available on Amazon Bedrock, currently in beta. On that platform AWS operates the service, and AWS is also the company that bills you for it.

The request path follows from that arrangement. Your application sends its Managed Agents calls to Amazon Bedrock, and each call is signed with your AWS credentials. So the three things to plan around are that the operator and biller is AWS, the destination is Amazon Bedrock, and authentication is an AWS signature.